After leaving five notes on a brochure layout, Priya, a marketing coordinator, looks back at the page and sees none of them. She assumes they were lost and starts retyping everything from memory into an email.

The retyping is unnecessary. Her brochure was made in Claude Design, where Claude generates a design on a canvas beside the chat and people refine it through conversation, direct edits and inline comments, which are comments left on the design itself. One known limitation is that inline comments occasionally don't appear on the page. They can still be seen by opening the comments view.

Priya should open the comments view for the design and read her five notes there. The same step helps a colleague she has shared the brochure with, if that person reports that the page looks empty of feedback.